The `1h` granularity of `/v1/organizations/usage_report/messages` aggregates usage into hourly time buckets and is intended for examining daily patterns. It has a default limit of 24 buckets and a maximum of 168 buckets. A request chooses it by setting `bucket_width=1h`. Claude Console organizations reach this endpoint through Claude Platform's legacy Usage and Cost API, using Admin API credentials. For new integrations, the Usage and Cost Analytics API (beta) is recommended.